Span nesting in Anthropic SDK tracing means that the SDK's OpenTelemetry spans appear as children of your application's spans. It happens when you call the SDK from inside one of your own spans and the tracer provider (the object that creates spans and passes them to your exporter) is set up and registered correctly. Tools in the Go SDK have an extra rule: spans that a tool creates nest under the tool span when they are started from the `ctx` that the tool runner passes to that tool.